**The Default row in my model picker says "Set by ANTHROPIC_DEFAULT_MODEL". What's that telling me?**

It means the Default option in Claude Code's `/model` picker currently resolves to the model named in your `ANTHROPIC_DEFAULT_MODEL` environment variable. That variable, available in Claude Code v2.1.236 or later, chooses the model new sessions start on by default, and Claude Code also points the Default option at it.

The exception is an organization default model. When one applies, Claude Code doesn't resolve Default to the variable's model. Because the label shows when Default resolves to the variable's model, you also shouldn't expect it when Claude Code is ignoring the variable, for example because the model isn't available to your account.